A catering company owner hears that a batch of cold emails could keep her invoices and confirmations from reaching paying customers months later. She can't see how the two would be connected.

The gotchas file of the outreach-composer skill, in Anthropic's Small Business plugin, describes the link and calls it the most damaging failure on its list. The cause is sending at volume to inferred addresses, meaning addresses guessed from a pattern and never verified. Bounces at volume get the sending domain flagged, and a flagged domain degrades the owner's real customer email for months.

The owner has no way to see it coming. As the file puts it, "nobody connects it back to an outreach batch from July." Its example of the bad approach is sending to all 12 contacts in a batch, including the 3 with pattern-guessed addresses.